`cache_control` is the marker used to configure prompt caching on the Claude API. Where the markers go should follow a design method and not guesswork. The method rests on the prefix-match invariant (caching works on a shared, byte-stable prefix of the request), on classifying inputs by how stable they are, on established breakpoint patterns, and on known anti-patterns. One robust shape for agent loops is an explicit breakpoint on the static prefix plus top-level automatic caching for the tail.